**Knowing when to quit: the structure of stopping rules**

Searching for a cheaper configuration of a Claude-powered app with an eval means adjusting several levers while holding quality equal or better. Such a search has no single finish line. It has four: one for rounds of prompt editing, one for reductions in the effort setting, one for the walk across combinations of model and effort, and one for the search as a whole.

Two of these rules depend on the noise band, the range within which eval results vary between runs of the same configuration. A difference that falls inside that range is not evidence of improvement.

For prompts, each new variant competes with the incumbent, meaning the best configuration found so far. Editing ends once two variants in a row have failed to beat it by more than the noise band. A ceiling of roughly 3-4 rounds per model applies as well.

For effort, the savings saturate stepwise. A second step down recovers less money than the first did, a third recovers less again, and variance rises along the way. The descent ends inside the noise band.

The rule for the whole search depends on gates instead. The final check is the joint confirm, a run that tests the chosen settings together against pass criteria. A pass means the configuration ships. A failure means the team honestly reports the best configuration that did clear its gates, and it does not reopen the search using the confirm data.

These patterns describe the expected shape of results on representative benchmark evals. They should always be re-measured on the app's own eval.